**Q: What's the top-to-bottom order of the income statement in the initiating-coverage skill?**

In the Task 2 (Financial Modeling) workflow of the initiating-coverage skill, from the equity-research plugin in Anthropic's financial-services repository, the income statement template opens with total revenue, then total COGS (cost of goods sold), then gross profit. Operating expenses come next, followed by EBITDA (earnings before interest, taxes, depreciation and amortization) and EBIT (earnings before interest and taxes). Below EBIT sit interest expense, interest income and other income/(expense), which lead to pre-tax income. Income tax and net income follow. The statement closes with two blocks, shares outstanding and then earnings per share.